A product manager wants to demo Claude building a budget report for his team on Friday, but he has no numbers of his own ready and no time to make some up. He asks whether the example code comes with something to practice on.

It does. The Claude Skills Cookbook, in Anthropic's anthropics/claude-cookbooks repository, includes realistic financial datasets in its `sample_data/` folder for use with Skills, the packages of instructions, code and resources that give Claude specialized capabilities. There are four files:

- `financial_statements.csv`: quarterly P&L, balance sheet and cash flow data
- `portfolio_holdings.json`: an investment portfolio with performance metrics
- `budget_template.csv`: a department budget with variance analysis
- `quarterly_metrics.json`: KPIs and operational metrics

For a budget demo, `budget_template.csv` is the closest fit to what he wants to show.